**Q: Weird one: through the Zoom plugin, Claude can find and list my Zoom recordings just fine, but as soon as it tries to pull a transcript it fails. Why would half of it work?**

The likely cause is that your token has the list scope but not the content scope. The MCP error reference in the partner-built Zoom plugin (anthropics/knowledge-work-plugins) describes this symptom, where recording search or list works but transcript-capable retrieval fails, and points to a missing `cloud_recording:read:content` scope. It gives the same likely cause when the tool `get_recording_resource` fails on scope. The fix is to add `cloud_recording:read:content` and mint a new token.